**My manager wants a dollar figure. We'd run about 10 million input tokens and 2 million output tokens a month through Claude Opus 4.8. How do I work that out?**

Multiply each volume by its own rate. Claude Opus 4.8 has a base price of $5 per million input tokens and $25 per million output tokens (often written $5 / $25 per MTok).

- Input: 10 × $5 = $50
- Output: 2 × $25 = $50
- Total: $100 a month

If the work goes through the Batch API, both input and output are discounted by 50%, which brings the same volume to $25 + $25 = $50. These figures leave out prompt caching, which has separate rates for cache writes and cache reads.